A researcher who wants to search a participant pool by describing it in natural language, or to draft a new study by talking it through in conversation, can do both from an AI environment. The same connection lets that researcher manage studies and interview sessions and open recorded transcripts and survey responses. The component that provides these abilities is Rally's MCP server, listed in the Claude marketplace as rally-mcp.